**The numbers in the Zoom RTMS protocol**

Zoom RTMS streams media over two WebSockets, a signaling socket and a media socket, and labels each message with a number in `msg_type`. As documented in the Zoom plugin for Claude, those numbers fall into three groups.

The first group sets up the connection. Type 1 is the client's signaling handshake, and type 2 is the response, from which the client takes the media server URL. Type 3 is the handshake on the media WebSocket, answered by type 4. With type 7, called Client Ready, the client returns to the signaling socket to say that it is prepared to receive data.

Heartbeats make up the second group. On receiving type 12 during a stream, the client must reply with type 13.

The third group carries content. Audio arrives as 14, video as 15, share as 16, transcript as 17 and chat as 18.

A separate field, `media_type`, uses its own numbering to state what the client is asking for. In the plugin's example handshake, audio counts as 1 and transcript as 8, so `media_type: 9` requests the two together. Audio is therefore 1 when requested and 14 when delivered, and transcript is 8 when requested and 17 when delivered. The same signaling handshake includes a `signature`, which the example generates from the client ID, the meeting UUID or session ID, the `rtms_stream_id` and the client secret.